Two colleagues want to link Claude to their Reco security data for different purposes. An analyst will ask questions by hand, and an automation engineer wants a job that runs unattended. Their team lead asks whether either setup could reveal more than it should.

Reco's MCP server, offered as a connector in the Claude marketplace, has two ways to connect. The first is OAuth, a sign-in authorization method, which mirrors the user's existing Reco permissions. That suits the analyst, whose view through Claude matches her permissions in Reco. The second is a scoped API key, intended for automated workflows, which fits the engineer's job.

On the lead's concern, the Reco listing states that "either way, access never exceeds what that credential is already authorized to see." By that account, the limit is set by the credential used: the analyst's Reco permissions in one case and the key's scope in the other.